**Planning note: splitting MCP tunnel setup into a provisioning job and a renewal job**

A team automating MCP tunnels on Claude Platform (research preview) can treat the two `setup` subcommands as jobs with different needs.

**The provisioning job runs `setup init`.** It does the work that involves the Claude API: attaching to or creating a tunnel, registering the CA it generates, and retrieving the tunnel token. Authentication is by Workload Identity Federation, which this job configures through its environment:

- `ANTHROPIC_FEDERATION_RULE_ID`
- `ANTHROPIC_ORGANIZATION_ID`
- `ANTHROPIC_WORKSPACE_ID`, if wanted, since it is optional
- either `ANTHROPIC_IDENTITY_TOKEN` or `ANTHROPIC_IDENTITY_TOKEN_FILE`, and exactly one of the two

`ANTHROPIC_SERVICE_ACCOUNT_ID` is missing from the list on purpose. The federation rule already lets the setup component determine the service account.

**The renewal job runs `setup renew-cert`.** Its purpose is narrower: it issues a new server certificate signed by the stored CA, and it makes no API calls while doing so. What it depends on is the destination where `init` saved that CA. When an aging server certificate is the only concern, this is the subcommand to pick, and full provisioning is not needed.

**Scheduling.** A threshold makes the renewal job safe on a fixed timetable:

```bash
docker compose run --rm setup renew-cert --output dir:/data --renew-before=720h
```

The value `720h` is 30 days. A run that finds 45 days of validity left exits as a no-op, and a run that finds 20 days left issues a replacement. Leaving the flag off would reissue the certificate on each run.